Priya maintains a TypeScript library with four other people. She is tired of approving the same typecheck command in Claude Code, but she doesn't want her shortcut to change what her teammates' sessions allow.

In Claude Code, the file that holds a permission rule or hook decides who it applies to. Two files are personal: `.claude/settings.local.json` and `~/.claude/settings.json`. A rule in either one affects only her.

Priya doesn't have to edit anything by hand. The next time Claude Code asks about the command, she selects **Yes, and don't ask again**, and Claude Code saves that rule to `.claude/settings.local.json`. She could also write the rule in either personal file herself:

```json
{
  "permissions": {
    "allow": ["Bash(pnpm tsc --noEmit)"]
  }
}
```

The file she leaves alone is `.claude/settings.json`, which applies to everyone in the repo once it is committed.